`local_command`, the field on a success `SDKResultMessage` that names the command which completed a turn without entering the agent loop, reports a folded name in the TypeScript Agent SDK (v0.3.268 or later). The value is reduced to lowercase letters and underscores, so `/reload-plugins` becomes `reload_plugins`. Commands that an MCP server provides report `mcp`, as does the built-in `/mcp`. Any command you defined yourself reports `custom`.